**Q: My Slack channel setup call to the Claude Tag API failed with a 409 conflict. I figure at least some of my settings were saved before the clash happened?**

They weren't, if the error code was `slack_channel_set_up_settings_conflict`. The beta Claude Tag API returns that code with HTTP 409 when the request set the Slack channel up and something else then changed the channel or removed it. In that case nothing of `settings` was stored.

Because the competing action may have been a removal, don't assume the channel is still set up. The details object, `BetaSlackChannelSetUpSettingsConflictErrorDetails`, gives you `slack_channel_id`, the identifier of the channel your request set up, starting with `slch_`.